Safe caching of list endpoints such as `tools/list` is one gain for a Model Context Protocol (MCP) client once sessions are gone. Two chores disappear as well: storing and sending back a session identifier, and working out which servers hold session state. These client-side simplifications come from SEP-2567, "Sessionless MCP via Explicit State Handles", created on 2026-03-11.